Finding a workspace ID under Settings > Workspaces requires getting into the Claude Console, and on Claude Models on Google Cloud (Anthropic managed) not everyone can. The way in starts at the Google Cloud console, and among the predefined IAM roles it is open solely to `roles/claude.admin`. A developer without Console access has to ask someone who has it. Administration by script is limited as well, since most of the Admin API is absent from this platform.